**Support reply: "Can I use `xhigh` effort on Claude Sonnet 4.6?"**

Hello,

No. Claude Sonnet 4.6 supports the effort parameter, which controls Claude's token spending per response, but `xhigh` isn't among its levels. It does take `max`. Claude Opus 4.6 and Claude Mythos Preview are in the same position: `max` yes, `xhigh` no. Claude 4.7 and later models offer both, and beyond those two groups no model supports `max`.

You described an agentic coding job that runs for about an hour. In general, that is what `xhigh` is for: long-running agentic and coding tasks of over 30 minutes, with token budgets in the millions. By comparison, `high` spends whatever a task needs for excellent results on complex reasoning, difficult coding or agentic work, and `max` targets the deepest reasoning and most thorough analysis, constrained only by the output token limit.

If you consider changing models, these IDs support effort:

- Sonnet: `claude-sonnet-5-6`, `claude-sonnet-5-5`, `claude-sonnet-5`, `claude-sonnet-4-6`
- Opus: `claude-opus-5-6`, `claude-opus-5-5`, `claude-opus-5`, `claude-opus-4-8`, `claude-opus-4-7`, `claude-opus-4-6`, `claude-opus-4-5-20251101`
- Haiku: `claude-haiku-5-5`
- Fable: `claude-fable-5-2`, `claude-fable-5-1`, `claude-fable-5`
- Mythos: `claude-mythos-5-2`, `claude-mythos-5-1`, `claude-mythos-5`, `claude-mythos-preview`

Watch the default when you switch. Your Messages API calls that omit effort run at `high` on Claude Sonnet 4.6. The same calls would run at `medium` on Claude Sonnet 5.6, Claude Opus 5.6, Claude Opus 5.5 or Claude Haiku 5.5, the four models with that default. All the others in the list default to `high`. Writing out a model's default gives exactly the result of leaving it unset.